Claude Platform on AWS is a way to build with Claude that gives access to the full Anthropic API, the programming interface that developers use to call Claude. Amazon Web Services (AWS) handles billing and sign-in. Anthropic describes it as built for teams that want frontier developer features from day one, and lists it among four paths in the webinar "Enterprise Transformation with Claude on AWS: Paths to Production".